**Q: Claude seems to be everywhere, so I assumed Anthropic had already passed the EU's 45 million mark by late 2025. Didn't it?**

It hadn't, according to Anthropic's own calculation. For the six-month period ending 31 October 2025, Anthropic calculated its average monthly active recipients in the EU and concluded that the number fell well below 45 million, the threshold set out in Article 33(1) of the DSA.

Two limits apply to that finding. It concerns recipients of Anthropic's online services in the EU, and it is tied to the six months that ended on 31 October 2025. Anthropic keeps monitoring the number and will publish updated information at least every 6 months, so a later period has to be checked against a later update.